Watching a background multi-agent job and halting it take two different routes in Claude Managed Agents, which is in beta. Halting is a request that you make to the agent, asking it to stop the job. That job is a workflow run, meaning one execution of an agent-written program. Watching happens on the event stream of the session that the run belongs to.